**Speeda connector: earnings and disclosure tools**

The Speeda connector, which brings Speeda's business intelligence into AI apps and tools and is listed in Claude's marketplace, has three tools for earnings and disclosure content:

- `get_financial_results_briefing_long_summary`
- `get_flash_earnings_report_content`
- `get_integrated_report_long_summary`

Two of the three names end in `_long_summary`, one for financial results briefings and one for integrated reports. The remaining name refers to the content of flash earnings reports.